The optional three-way split in eval hill-climbing on a Claude-powered app holds back a test slice of the eval cases until iteration is over. Eval hill-climbing is the cycle of running an eval, changing the app and running it again. When that cycle ends, the held-back slice is run on the baseline and on the winner only. Intermediate rounds are not scored on it. The two resulting scores supply the baseline-versus-winner delta that leads the final report.